Helm stops with an error halfway through a quiet Sunday's maintenance at a photo-printing shop, and the message mentions a single conflict, on `.spec.replicas`. The developer wonders whether to ignore it. The shop's order assistant runs on self-hosted Claude Managed Agents in Google Kubernetes Engine (GKE), and this is step 3 of moving from the Agent Sandbox `v1alpha1` API to `v1beta1`.

Ignoring the failure isn't allowed, because the move continues only after the sandbox chart's `helm upgrade` succeeds. When that conflict is the only failure, the developer repeats the whole step with `--force-conflicts` added:

```bash
kubectl -n cma delete sandboxwarmpools --all
helm upgrade cma kubernetes/chart --namespace cma -f cma-values.yaml --wait --force-conflicts
kubectl -n cma rollout restart deployment
```

The commands run from the top directory of the server's release archive, with the environment's own namespace, Helm release, values files, and `--set` options.